# How to Deploy Proxy Variables to Claude Desktop Local Sessions

These steps are for administrators whose developers run local Claude Code sessions in the Code tab of Claude Desktop.

1. **Confirm the version.** Each developer needs Claude Desktop v1.44121.0 or later.

2. **Write the variables into managed settings.** They belong in the `env` block of Claude Code's managed settings, which you deploy through MDM (mobile device management) or as a file. The following sets a new proxy address and lets traffic to `git.example.com` skip it:

   ```json
   {
     "env": {
       "HTTPS_PROXY": "http://proxy.example.com:8080",
       "HTTP_PROXY": "http://proxy.example.com:8080",
       "NO_PROXY": "localhost,127.0.0.1,::1,.local,git.example.com"
     }
   }
   ```

3. **Handle first-time machines.** On a computer with no Claude Code managed settings so far, also set the `parentSettingsBehavior` key to `"merge"`. This keeps the policy that Desktop passes to sessions in force.

4. **Plan for WSL on Windows.** Creating a managed settings file on Windows also takes WSL sessions away from developers until you allow them.

5. **Apply the change.** Ask developers to quit Claude Desktop, reopen it, and begin a new local session.

6. **Verify.** Get a zip file of Desktop's logs, open `main.log`, and search for `env from Claude Code managed settings`. The names of your variables appear on that line after the word `set`. When no such line exists, look again at Desktop's version and at whether your policy arrived on that computer.